A waitlist for earlier access was the option Anthropic offered on September 17, 2026, alongside its statement that projects already on Pro and Max would remain in their current form for the moment, with an upgrade to come later. Both points were part of the beta launch of Claude Code's redesigned projects.